Andre coordinates events at a conference venue that runs on Google Workspace. He wants Claude Tag sessions to call Google services as the bookings mailbox user, and a colleague has been generating short-lived tokens by hand.

A Claude Tag Bundle credential of type `gcp_service_account_key` replaces that chore: Claude Tag gets the access token itself and adds it to the session's matching requests. It is created with the beta Claude API endpoint `POST /v1/organizations/claude_tag/bundles/{bundle_id}/credentials`. The `key` field holds the JSON key file of a Google Cloud service account as a string and is never returned. The `scope` field holds one or more OAuth scopes separated by spaces.

```json
"auth": {
  "type": "gcp_service_account_key",
  "key": "<contents of the JSON key file>",
  "scope": "<scope-1> <scope-2>",
  "subject": "bookings@venue.example"
}
```

The optional `subject` is the email address of the Workspace user to act as. Null acts as the service account.